**Turning fragments into a complete tool input**

To get a usable input out of a tool call that the Claude Messages API streams in pieces, a client starts a buffer, grows it, and parses it at the end. The buffer starts as `input_json = ""` when a `content_block_start` event with `type: "tool_use"` arrives. It grows through `input_json += event.delta.partial_json` whenever a `content_block_delta` has `type: "input_json_delta"`. Parsing waits for `content_block_stop`. These three steps are called the accumulation contract, and they apply whether or not the tool sets `eager_input_streaming` for fine-grained tool streaming.